**`statusLine` from the Enterprise Admin Console**

`statusLine` in the Enterprise Admin Console's Claude Code JSON sets the status line that developers see in Claude Code, and it requires version 2.1.336 or later. It takes the place of a status line from the computer's Claude Code managed settings, and it also shows instead of the developer's own. If the console leaves `statusLine` unset, the computer's status line shows. Versions before 2.1.337 are an exception: on them the computer's status line stays hidden even when the console sets none. The VS Code panel has no status line.